**If uploading to Claude's Files API is free, does that mean Claude reads my PDF for free once it's stored? I'm using the TypeScript SDK.**

Only the file operations are free. Uploading, calling `client.files.list()` and calling `client.files.delete()` cost nothing. Billing starts when a file's content is used in a message: that content is charged as input tokens.

For example, a Messages API request containing this content block, where `uploaded` is the result of `client.files.upload`, is billed for the document as input:

```typescript
{
  type: "document",
  source: { type: "file", file_id: uploaded.id },
}
```

Referencing a file by `file_id` spares you from re-uploading it across multiple API calls, but the content used in those messages still counts as input tokens.